What looks like a duplicated project in a spend report is normal for the beta Usage and Cost Analytics API on Claude Platform, and the rows themselves explain it. If one ID starts with `claude_proj_` and the other with `chan_`, the project was upgraded. If the ID repeats and the tag values vary, the value was set, removed, or changed within the range, and every value with usage or cost is listed. If both repeat, the request groups by another dimension or sets `time_bucket_width` (Java and PHP: `timeBucketWidth`; C# and Go: `TimeBucketWidth`).